**I assumed that changing an environment's config in the Claude platform's beta Environments API would be a PUT or PATCH call. Is that right?**

No. Update Environment uses POST. You send `POST /v1/environments/{environment_id}` to change the configuration of an environment that already exists. A GET on that same path is Get Environment, which fetches one specific environment by its ID. In both calls, `{environment_id}` stands for the ID of the environment you want.

```
GET  /v1/environments/{environment_id}    # retrieve one environment
POST /v1/environments/{environment_id}    # update its configuration
```